A bug fix, small update or non-breaking improvement to a Model Context Protocol (MCP) extension does not have to wait for the core maintainers or go through a fresh proposal. The people who maintain the extension repository handle such changes, and they can release a new extension version on their own schedule. This independence from the core protocol was set out in SEP-2133, the extensions proposal dated 2025-01-21. That proposal has Final status and does not reflect protocol changes made after it was finalized.